A student who installed Rust, Go and Node only for her own Windows account asks whether a sandboxed agent can run them, and whether it could alter them or read her cargo login.

With the profile grant in place, Anthropic Sandbox Runtime (Windows alpha) gives the sandbox group read and execute access, never write, to per-user tool directories. The list includes `%LOCALAPPDATA%\Programs`, `%LOCALAPPDATA%\Microsoft\WinGet`, `%APPDATA%\npm` and `%LOCALAPPDATA%\pnpm`; the Node version managers in `%APPDATA%\nvm`, `%APPDATA%\fnm`, `%LOCALAPPDATA%\fnm_multishells` and `%LOCALAPPDATA%\Volta`; and `go`, `.dotnet`, `%LOCALAPPDATA%\Microsoft\dotnet`, `.bun`, `.deno`, `.jdks`, `pipx`, `miniconda3`, `anaconda3`, `.nuget`, `.rustup` and `.cargo`.

Her toolchains therefore run inside the sandbox, and the grant gives no way to change them. In `.cargo`, the shims, registry and config are readable, while `credentials` and `credentials.toml` stay denied.